GitHub repositories, files and memory stores can all be mounted into the container of a Managed Agents session in the beta Claude API. In the session object, a repository appears with `type: "github_repository"`, giving its `url`, where it is mounted (`mount_path`) and, optionally, a branch or commit `checkout`. A file appears with `type: "file"`, its `file_id` and its own `mount_path`. An attached memory store appears with `type: "memory_store"`. All three are listed together under `resources`.